`await foreach (var message in runner)` iterates over the responses of the C# SDK's beta tool runner for the Claude API. In the body, `TryPickToolUse` combined with `FirstOrDefault` locates the first content block in which Claude calls a tool. When the stop reason differs from `tool_use`, or no block turns up, `continue` without touching state so that the loop exits normally.

```csharp
var toolUseBlock = message
    .Content.Select(block => block.TryPickToolUse(out var toolUse) ? toolUse : null)
    .FirstOrDefault(toolUse => toolUse is not null);

if (message.StopReason != "tool_use" || toolUseBlock is null)
{
    continue;
}
```